`data_retention_periods` is a row of type `data_retention` in the effective organization settings response of Anthropic's Compliance API. When chat retention is fixed at 90 days, it looks like this:

```json
{
  "name": "data_retention_periods",
  "type": "data_retention",
  "value": {"chat": {"type": "fixed", "timescale": "day", "duration": 90}}
}
```

Two simpler rows can sit in the same `settings` array. `content_redaction_enabled` is a `boolean` row for content redaction, and `ip_allowlist_ip_ranges` is a `string_list` row whose entries are ranges such as `10.0.0.0/8`.